**Q: Could I pass `X-Forwarded-For`, `webhook-team`, or a value with accented letters as custom headers on Inference hooks requests?**

None of the three is allowed. For Claude Enterprise Inference hooks, the custom headers sent to your AI security server can't collide with reserved names:

- Request-framing headers such as `Host` and `Content-*`.
- Proxy and cookie headers.
- Client-address headers such as `X-Forwarded-*`, which rules out your first choice.
- The `webhook-*` signature headers, which rules out your second.
- Anything with the `X-Anthropic-*` prefix.

Names must consist of standard HTTP token characters, with `-` in place of `_`, so `team-token` has the right form and `team_token` doesn't. Values are restricted to printable ASCII, which excludes accented letters.